Message Batches API requests can carry Claude's web search tool, and the search calls are priced exactly as in regular Messages API requests. What differs is pacing. To protect shared capacity, the Batches API throttles web search requests for each organization. A large batch containing many searches might therefore need more time to finish. The organization's web search rate limit appears on the Rate limits page in the Claude Console.